**Q: I'm new to Claude Code and my CLAUDE.md is getting long. Does Claude read it once at the start, or am I paying for it over and over?**

Claude Code prepends `CLAUDE.md`, your project notes file, to every turn, so it goes out with each message rather than once per session. The bill is gentler than that sounds: thanks to prompt caching, turns after the first are charged at the much cheaper cache-read rate, and the dollar cost ends up lower than the raw line count would suggest.

Caching does not give you the space back, though. The file still occupies room in the context window, the maximum amount of text the model can consider at once, on every single message. That is the reason to keep `CLAUDE.md` lean.